A model working with an MCP server may finish with some state and want to free its resources, or it may forget which state handles (the IDs returned by `create_*` tools) it obtained earlier. Releasing resources is the job of a `destroy_*(handle)` tool, and recovering a lost inventory is the job of a `list_*()` tool. SEP-2567, the Model Context Protocol proposal created 2026-03-11, suggests offering both in its non-normative guidance and requires neither.